**Granting the right permissions role by role**

Lucien looks after an Enterprise organization with HIPAA compliance enabled, where permissions are assigned by job. He enabled everything at the organization level, yet the lab technicians still can't run analyses on their laptops and the modelers can't attach their server.

The missing piece is custom roles. A HIPAA organization that uses them must also turn on Claude Science's required permissions for each role:

- **Local code execution** for roles that need to run Claude Science code.
- **Claude Code** and **Computer access** as well, for roles that should use **Add compute** to connect a machine.

Before a role gains Claude Code, its members should copy needed work out of their Cowork task folders, because tasks inactive for more than 30 days can then be permanently deleted by default. Protected health information (PHI) must stay out of Claude Science.